**Q: Two constraints on our Claude Enterprise MCP tunnel host: `api.anthropic.com` is blocked, and my lead is still deciding whether a CA key may live on it. What changes with that decision?**

The decision picks between the two bring-your-own-certificate options. If the key may live there, use "your own CA", the option for deployments that have no access to `api.anthropic.com` or can't be given a setup token (the Owner-created token for adding a CA to the tunnel). You create the certificate authority (CA), and its key is in the deployment.

If your lead says the key must stay out, use "your own server certificate". You create a dedicated CA, then issue the server certificate for the stack's proxy, `mcp-proxy`, and renew it yourself. In both cases the Owner skips creating a setup token.